**Older skills I built with Claude**

*I made a few skills with Claude a while back and saved them. My company is on Enterprise with security scanning turned on. Have they been scanned, and could I lose access to them?*

Check when you saved them. Skills created with Claude and saved before November 13, 2026 fall outside your organization's skill and plugin security scan, the Enterprise feature that looks for signs a skill misuses its access. Those skills continue to work as they are. The next version of such a skill is scanned, though, provided you're among the members whose uploads are scanned (organizations with custom roles can choose that). A scanned new version becomes usable once it passes or ends in a warning.